A configuration file might hold a dated Haiku ID for one job and an alias for another. If those values name the retired Claude Haiku 3.5 or Claude Haiku 3, they all converge on one string when moving to Claude Haiku 5.5:

```text
claude-3-5-haiku-20241022  ->  claude-haiku-5-5
claude-3-5-haiku-latest    ->  claude-haiku-5-5
claude-3-haiku-20240307    ->  claude-haiku-5-5
```

The first line is the Claude Haiku 3.5 ID, the second is its alias, and the third is the Claude Haiku 3 ID. Amazon Bedrock code should take the Claude Haiku 5.5 ID given for that platform.